A developer running a plant-identification app wants a nightly job that checks how much prepaid Claude credit is left and pings him before it runs dry. He can't find a balance to query, and on Claude Platform on AWS none exists.

Billing runs through AWS Marketplace. Usage is expressed in Claude Consumption Units (CCUs), which are metered each hour. The charges are invoiced monthly in arrears, meaning after the usage has happened, and they land on the customer's AWS bill. CCUs are not credits bought ahead of time, so there is no CCU balance to drain and no commitment to meet.

His low-balance alarm has nothing to watch. To follow costs instead, he can open the **Cost** page in the Claude Console for breakdowns by model and workspace, or see the aggregated CCU line item in AWS Cost Explorer.